"Treat tool output as untrusted" and "Handle async tool output safely" are two pieces of Anthropic guidance for async tools on the Claude Messages API, which are tools that run in the background and deliver results later. The first applies to real output such as a test log, which can carry text from outside the developer's control. The second applies when a tool takes a risky step, with a deploy or a payment as examples. Both become relevant once the async tool loop tutorial's stand-in tools are replaced with real ones.